Mariam maintains a mail relay, and a review has shown that two reasonable-looking settings, used together, quietly turn off a security check. She wants to know what kind of repair to make first.

The Claude Security plugin for Claude Code answers this in its Configuration Interaction Audit, stage 3 of the attack-surface-analysis skill. The audit gives Claude a preference order for fixing an inconsistent option combination. The first choice is to reject the combination at configuration load with a clear error. The second is to fix normalization ordering, the sequence in which loading code rewrites option values, so that a security option cannot be silently rewritten. The third is to make the dependency explicit, so that enabling one option requires the other, with a logged notice. For Mariam's relay, a load-time rejection is the preferred fix.